**Coverage of the Zoom AI Services API**

The Zoom AI Services API currently has a Scribe-focused OpenAPI surface, according to the AI Services reference in the Zoom plugin, a partner-built Claude plugin in Anthropic's knowledge-work-plugins repository. The reference counts 6 endpoint operations spread over 4 path templates. It lists just 1 tag, the label under which the endpoints are grouped, and that tag is Scribe, which holds all 6 operations.